# Decision guide: does the FreshBooks connector for Claude fit the job?

The FreshBooks connector is a Claude marketplace listing that brings answers from a FreshBooks account into Claude. The questions below match common needs against what its listing states.

**Do you want to know what is driving your costs?** This fits. The listing says that you can ask Claude for expenses broken down by category, so that cost drivers become visible and trends can be spotted before they turn into problems.

**Do you want to follow money coming in and going out?** This also fits. According to the listing, the connector gives a real-time read on both, and Claude can be asked to compare one period with another, flag slow months, or summarize your overall cash position.

**Do you want Claude to change something in FreshBooks for you?** This does not fit. The connector is read-only: it answers questions and makes no changes on your behalf, and your financial data remains where it is.

**Do you want to check its scope before adding it?** Read the tool names. The listing shows 20 tools across three groups, identified by the prefixes accounting-reports, accounting and business-profile. The business-profile group has only one member:

```
business-profile__list_businesses
```

The remaining 19 tools belong to the two accounting groups, and the action in each of the 20 names begins with either "get" or "list".